Prompts written for thinking disabled are one of five areas to review when moving from Claude Opus 5 to Claude Opus 5.5. The remaining four are tools for complex visual inputs, safeguard refusals, progress updates shown to users and the calibration of effort. Advice on each of these differences is collected in Anthropic's model-specific guide "Prompting Claude Opus 5.5".